# How to put Claude Managed Agents definitions under version control with `ant apply`

An integration with Claude Managed Agents, Anthropic's hosted agent service, comes in two clearly separated parts. Setup defines the agent (model, tools, skills, system prompt) and the environment (the sandbox configuration). Runtime code runs sessions, the individual runs of the agent. These steps cover setup with the `ant` command-line tool, version 2.18.0 or newer.

1. **Write the definitions as files.** Put the agent in `agents/<name>.md`, with YAML frontmatter (`name`, `model`, `tools`, `mcp_servers`, `skills`) and the system prompt as the Markdown body. Put the environment in `environments/<name>.yaml`. When reusing an existing environment, write no environment file, because it would create a second one, and leave it out of the commands.

2. **Preview, then sync.**

   ```sh
   ant apply --dry-run -v agents/<name>.md environments/<name>.yaml
   ant apply agents/<name>.md environments/<name>.yaml
   ```

   The first command prints the full plan and changes nothing. The second asks, then creates; run it again after any edit to update. Name the files explicitly. Passing `.` or a directory also creates anything else in it that looks like a resource.

3. **Keep the lockfile.** The resulting resource IDs are written to `claude-lock.json`. Store it beside the definition files and commit both if you work in a repository. Without it, the next `ant apply` creates duplicates.

4. **Hand the IDs to runtime.** Copy the agent and environment IDs into the app's own config or environment variables once, so that the running app does not depend on the lockfile.

5. **Catch mount errors in runtime code.** Session resources are resolved when `sessions.create()` runs, so that call is where a bad mount is reported, ahead of any token use. The call does not provision the sandbox itself.